**Retention of Claude Tag network events**

Network events, the records of outbound requests in the **Network events** export on the Claude Tag **Activity** page, follow an organization's data retention period when it has one that applies to them. Each event is then deleted after that period or after 7 days, whichever is later. With no such period, Anthropic can hold the events until the organization is deleted. Deleting a session through the Compliance API (Enterprise plan, with the delete endpoint in beta) can remove its events sooner; deleting a session any other way can leave them in place.